**`claude plugin validate` and unpinned `npx`**

`claude plugin validate`, a Claude Code command for checking plugins, received an extra note in version 2.1.359, released January 5, 2027. The note applies to hooks that run `npx` without an exact version. The release described it as a note added to the command, concerned with how a hook invokes `npx`.

```
claude plugin validate
```